Room for improvement remained in two areas, Anthropic wrote on December 12, 2025: Claude's agentic performance at generating circuit board reference designs, and its general understanding of that task. The reason given was the novelty of an environment that includes domain-specific tooling and requires deep subject matter expertise. Even so, electrical engineers were already turning unstructured documentation into reference designs in Diode Computers' Zener schematic language ahead of review, and the tool they used to auto-generate them was Claude Code.